**`ssh -N -L` for Claude Desktop SSH sessions**

`ssh -N -L` is the terminal command that makes a dev server on a Claude Desktop SSH session's remote machine reachable from your local browser. You run it on your own computer, because Desktop leaves port forwarding off on its connection to the remote machine. For port 3000 on a host that you reach with `ssh devbox`, the command is:

```bash
ssh -N -L 3000:localhost:3000 devbox
```

After it connects, the command prints nothing. Keep it running, and point your browser at `http://localhost:3000`.